**Q: I administer our Starburst setup, and an analyst wants to connect Claude to it. I'm assuming the access rules we already have would still apply, and that it can't just run forever or dump a huge table. Have I got that right?**

That matches what the Starburst listing in the Claude marketplace says. According to the listing, the Starburst MCP server enforces existing permissions, timeouts, and result-size limits while it works. Within those controls, the listing names three things the server enables across Starburst catalogs: governed data discovery, lightweight sampling, and execution of analytical queries. An analyst could therefore have Claude find what data is available, look at a small sample, and run an analytical query, with your permissions and limits still enforced.